A variant of a Claude-powered app can fail to appear in a `/claude-api build-eval` report with no warning when its directory has a descriptive name such as `v1-better-prompt` or `variant_a`. The report builder skips anything outside its naming pattern. The fix is to move the description into the first line of `change.md` and name the directory exactly `baseline` or `v<N>`, for example `v1` or `v2`.